A repair entered after the most recent export never reaches an investigation timeline that is built from exported files. For that reason, maintenance data should be labelled in the evidence appendix as export-sourced and not left to read as live. Apart from this freshness limit, running without Limble or another live CMMS (maintenance system) connector costs little: `data-consolidate` delivers maintenance history in the scheduled export, and the check for correlation with maintenance events works as usual. The assessment and the instruction to Claude both come from `root-cause-capa` in the Claude for Manufacturing plugin.